**OTEL or Compliance API for reading Cowork and Claude Code sessions?**

*Both seem able to give me prompts. Which should I pick?*

For session content, Anthropic recommends the Compliance API, even though OpenTelemetry (OTEL) logging can capture prompts and responses too. The two overlap but serve different needs. OTEL pushes per-event telemetry to infrastructure that you operate, while the activity is happening. The Compliance API is a retrieval tool: Anthropic retains per-session transcripts, and you fetch them afterward. Choose OTEL for a live event stream into your own systems, and the Compliance API's session endpoints for transcripts. Running both works well, since OTEL events and Compliance API records carry shared organization and user identifiers that you can join on.